**What is the Playground plugin in Anthropic's claude-plugins-official repo? I saw the folder and couldn't tell from the name.**

The Playground plugin, which lives at `plugins/playground` in Anthropic's claude-plugins-official GitHub repository, creates interactive HTML playgrounds. Its README describes these as "self-contained single-file explorers that let users configure something visually through controls, see a live preview, and copy out a prompt." Each playground is therefore a single HTML file. A person opens it, changes settings with the controls, watches the preview respond, and ends up with a prompt that can be copied back into Claude. The repository's `/plugins` folder holds the internal plugins that Anthropic develops and maintains.